Two different situations lead to the same status code when Claude Enterprise group membership is edited through the Admin API. In the first, a script tries to add a person who has not joined any organization in the enterprise. In the second, it tries to remove a person who is not in the target group. Error handling should therefore look at which operation ran, the add (`POST` on the group's `/members` path) or the removal (`DELETE` on `/members/{user_id}`), since both situations return 404.